# Two kinds of struct in the Go MCP weather server

The Model Context Protocol (MCP) weather server built with the MCP Go SDK sits between two parties. On one side is an MCP host, Claude for Desktop, through which the LLM calls the tools `get_alerts` and `get_forecast`. On the other is the National Weather Service API, which supplies the data. The tutorial that builds it expects knowledge of Go and of LLMs like Claude, and it defines a separate family of structs for each side.

Input structs describe what a tool accepts. Every field has a `json` tag, which names the parameter, and a `jsonschema` tag, which describes it:

```go
type ForecastInput struct {
	Latitude  float64 `json:"latitude" jsonschema:"Latitude of the location"`
	Longitude float64 `json:"longitude" jsonschema:"Longitude of the location"`
}

type AlertsInput struct {
	State string `json:"state" jsonschema:"Two-letter US state code (e.g. CA, NY)"`
}
```

The forecast tool therefore takes two `float64` coordinates, `latitude` and `longitude`, while the alerts tool takes a single string named `state`.

Response structs hold what the weather service sends back, and they carry `json` tags only:

```go
type AlertProperties struct {
	Event       string `json:"event"`
	AreaDesc    string `json:"areaDesc"`
	Severity    string `json:"severity"`
	Description string `json:"description"`
	Instruction string `json:"instruction"`
}
```

`AlertsResponse` holds a list of `AlertFeature` values, and each of those wraps an `AlertProperties`. For forecasts, `PointsResponse` holds the `forecast` URL, and `ForecastResponse` holds `ForecastPeriod` entries with the JSON fields `name`, `temperature`, `temperatureUnit`, `windSpeed`, `windDirection` and `detailedForecast`. A `jsonschema` tag is thus the quick way to recognize a tool's input type in `main.go`.